**Jobs die at the same time of day, over and over. Does oncall-kit's runner example blame cron for that?**

It does when a cron job fires at that time, and it attaches a caveat. The fictional runner-infra triage reference in Anthropic's oncall-kit says that CI jobs dying at a consistent wall-clock time, coinciding with a cron job such as cleanup or image GC (garbage collection), usually means the cron is killing or starving live jobs. The step is to correlate the cron schedule with the failures and propose rescheduling it. The example marks this correlation row as unverified, with provenance given as *(seen 1×, unverified: INC-125)*, an invented incident.